Claude Haiku 4.5 was removed from Claude's model selector, the menu for picking a model, in three products on Oct 29, 2026: chat, Claude Cowork, and Claude Design. According to Anthropic's changelog, the removal covered the Free, Pro, and Max plans, and it also applied when those products were used through Claude Desktop or Claude Mobile.